The enterprise-search plugin, published in Anthropic's GitHub repository anthropics/claude-tag-plugins, lets @claude search across all connected sources, read documents and submit relevance feedback. Its enterprise-search skill relies on three endpoints of the Glean Client REST API:

```
POST /rest/api/v1/search
POST /rest/api/v1/getdocuments
POST /rest/api/v1/feedback
```

Glean's full Client API is much larger and includes chat, collections, people and autocomplete. The skill's API reference covers only these three endpoints and notes that Glean-compatible backends may not implement the others.